**Reading the first half of a preserved-thinking migration report**

On Claude API models with preserved thinking, such as Claude Fable 5.2 and Claude Haiku 5.5, each `thinking` block carries a `signature` that records the system prompt, tools and messages that came before it. An integration that edits that earlier content between requests breaks the match. It then loses the reasoning after the edit, or the request fails. A migration finds those edits and fixes them, and its report is laid out so that a reader can judge the evidence before the fixes.

The report begins by stating its assumptions: the scope, the traffic classes covered, the platform and model, the enforcement status of the check, and the quality bar. The model matters because the outcome of the prefix check differs from one model to another. Two identifiers go with that check, `prefix_mismatch_behavior` and `input_transformations`.

A baseline follows, with three measurements:

- the share of conversations that contain a break;
- the turn of the first break, given as a median and a range;
- replayed-thinking coverage, meaning how much of the test slice actually sent earlier thinking back.

These figures count conversations because one stale block fails again on every later request that replays it, so a per-request count inflates the damage.

After the baseline comes the table of causes, captioned "ranked by reasoning lost", with this header:

```
Pattern | Site (file:line) | Traffic class | Deliberate? | Conversations affected | First-break turn | Reasoning lost (turns)
```

The cause that costs the most reasoning occupies the top row, and each row points to the file and line where the edit happens.